**After a `thread_` failure I rebuilt the resume call without `thread`, but kept it minimal like the continue request. What's missing?**

A continue request can be minimal because the message thread supplies the stored context. Once it fails with an `error_code` that starts with `thread_` and you resume with the full conversation, you supply everything yourself. Under Resumable Messages (beta), that request includes:

- `system` and `tools`
- the earlier turns
- the complete blocks of the paused turn
- the same resumption token
- the same beta headers

This list holds whether you drop `thread` entirely or start a new thread. A new thread isn't a chance to reconfigure the turn: the limit on which fields can change when resuming applies there too.